**Q: I have the basic send-the-token-back loop working. Can I reuse it unchanged for batch jobs, message threads and tool use?**

Don't assume so. Resumable Messages, the Claude API beta that continues a paused turn with a resumption token (header `resumption-2026-10-08`), have specific rules when you combine them with tools, message threads or the Message Batches API. Read those rules for each feature before you port the loop. Tools show why: when you resume, a complete `tool_use` block goes back without a `tool_result`, and a retry can run server tools again.

Refusals form a separate set of rules, together with server-side fallback, in which another model takes over a turn that was refused. One of them holds regardless: don't run the tool calls of a refused response.